**Decision guide: your personal Claude account is covered by an Enterprise domain claim**

A domain claim is how a Claude Enterprise admin moves personal Free, Pro, and Max accounts on the company's verified domain into the Enterprise workspace. If your account is covered, you have until the claim's deadline to sign in and choose how to migrate. That deadline falls 30 days after the admin initiated the claim. It is the same date for everyone in the claim, no matter when you first sign in, and the admin can't set a different one.

**If you want to keep your work,** choose **Merge and join**. Your existing chats, projects, files, and memory come into a new account within the Enterprise workspace.

**If you want a clean start,** choose **Join fresh**, which gives you an empty Enterprise account.

**If your organization has HIPAA readiness or customer-managed encryption keys (CMEK) turned on,** Join fresh is your only option. You are notified as usual, but nothing from your personal account moves over.

**If you do nothing,** your personal account is deactivated at the deadline and you can't get into it anymore. You receive a fresh Enterprise account by default, and your data is emailed to you.

**If you pay for Pro or Max,** the subscription is canceled automatically at the deadline with a prorated refund, and any usage credits left on the account are refunded too. Purchases through the Apple App Store are the exception. A domain claim can't cancel them, so you need to cancel the subscription yourself in your Apple ID settings.